A public library's reference-desk assistant has a staff console with one "save changes" function. The developer wrote it to push every edited field of a live conversation as a single block of agent settings: model, prompt, tools, display name and spending cap.

Claude Managed Agents treats those fields differently. Once a session (a stateful interaction with an agent) exists, only two agent-configuration fields can change: `tools` and `mcp_servers`. They are passed to `sessions.update()` as `agent.tools` and `agent.mcp_servers`, the session must be `idle`, and each array is a full replacement.

`title`, `metadata` and `budget` can also be updated, but through their own session-update paths, outside the agent configuration. A different `model`, `system` or `skills` has to be chosen at creation with `agent_with_overrides`. The console's save function should split edits into these three groups and show the last group as read-only on existing sessions.